**Q: New to this. I started Claude Code for the first time in a locked-down container and setup stopped on a connection check. What does it want from me?**

The first-run setup in Claude Code includes a connectivity check, and when it can't reach `api.anthropic.com` or `platform.claude.com` it points you to Claude Code's network access requirements. Those are the hosts Claude Code needs to reach, and they have to be allowlisted in both your proxy configuration and your firewall rules. Containerized and restricted networks like yours are where this matters most.

Begin with the two hosts the check tests. `api.anthropic.com` carries Claude API requests, and `platform.claude.com` is required for both Console and claude.ai sign-ins. Other features add hosts, such as `claude.ai` for claude.ai account authentication.